Stale tag values can linger in an incremental Compliance API export of Claude Enterprise chats, since editing a tag does not necessarily advance `updated_at`. A separate signal covers the gap, though it is sparse: it names changed tag keys by `tkey_` ID and reveals neither the key's text nor any value, and a chat entering or leaving a project produces no record. That signal is the `claude_chat_tags_updated` activity in the Activity Feed.